`client.Messages.CountTokens` is the token counting method in the Claude API C# SDK. It takes a `MessageCountTokensParams` object carrying a `Model` and `Messages`, and awaiting it yields a `MessageTokensCount`. The count itself is on that result's `InputTokens` property, which the example stores in a `long`.

```csharp
MessageTokensCount result = await client.Messages.CountTokens(new MessageCountTokensParams {
    Model = "claude-opus-5-6",
    Messages = [new UserMessageParam { Content = "Hello" }],
});
long tokens = result.InputTokens;
```